The developer of a contract-drafting tool has been passing the credit token from a refusal as a plain string when retrying on another model. She changes the code to pass an object, and the retry starts failing with a 400 `invalid_request_error`:

```text
fallback_credit_token: Input should be a valid string
```

Her tool uses fallback credit, a beta Claude Platform feature for retrying a refused request on another model without paying to cache the conversation twice. The object form of `fallback_credit_token` needs the `fallback-credit-2026-07-01` beta, and her request lacks it.

One fix is to send that beta:

```text
anthropic-beta: fallback-credit-2026-07-01
```

The other is to go back to sending the token as a string. When adding the beta, she should send the same betas on both the first request and the retry, since a beta on only one of them can fail the match between the two.